# "Why Did This Change?" Symptoms and Explanations for the Claude Desktop Code Tab

Each entry pairs something a user may notice in Code, the Claude Code area of Claude Desktop, with the July 2026 release behind it.

**A message hangs in an SSH session after the laptop wakes up.**
SSH sessions run against a remote host. Version 1.21459.0 (2026-07-14) improved their connection handling so that messages no longer hung after the computer woke from sleep, and sessions recovered from repeated disconnects. On an older version, update the app.

**A reconnecting indicator is showing.**
This indicator was added in the same release. It appears while the SSH connection is being restored.

**The preview pane says that a page can't be displayed.**
The message replaced the blank page that used to appear. From v1.21459.0, the pane explains the problem and offers to open the site in your browser. The release also gave the pane a browser-style address bar.

**The branch for a new session has a meaningful name.**
Local Code sessions used to receive random adjective-noun branch names. Version 1.19367.0 (2026-07-07) replaced those with descriptive names drawn from the first message you send.

**The transcript looks narrower than before, but a colleague's does not.**
Version 1.19367.0 changed the default width of the transcript and the composer (the message box) to a narrower, more readable column. Anyone who had already chosen a width in Settings → Appearance kept that choice, which can explain the difference between two computers.